**How to register a company you resell Claude access to**

These steps use the Claude API's `POST /v1/user_profiles` endpoint, which registers one of your end customers as a user profile and returns an ID for the requests you make on that customer's behalf.

1. Set `access_type` to `passthrough`. If you omit it, the profile gets the default, `application`, which describes an individual end-user of your product and not a reseller customer.
2. Put the company's real-world name in `name` if you know it. The parameter is optional for every profile and holds up to 255 characters.
3. Inside `external_user_details`, choose an `entity_type`. The four values are `individual`, `business`, `non_profit` and `government`.
4. Also inside `external_user_details`, set `onboarded_at`. For a `passthrough` profile this is the moment the company became your customer; for an `application` profile it would be the end-user's sign-up time. Send a complete RFC 3339 timestamp that lies no more than 1 minute in the future.
5. Add the `anthropic-version` or `anthropic-workspace-id` header if you use them. Both are optional.

```http
POST /v1/user_profiles

{
  "access_type": "passthrough",
  "name": "Harbor Logistics",
  "external_user_details": {
    "entity_type": "business",
    "onboarded_at": "2025-06-12T14:00:00Z"
  }
}
```

Save the `id` from the response so that you can send it later.

One exception affects steps 3 and 4. The legacy `user-profiles-2026-03-24` and `user-profiles-2026-08-18` beta headers do not accept `external_user_details`. They take a top-level `external_id`, and `user-profiles-2026-08-18` also takes `external_user_onboarded_at`.